A cruise line's IT developer keeps a checklist for configuring Claude by hand in the Slack channel of every ship and wants to replace it with code. Before budgeting the work, she needs to know whether her company can use such an interface at all.

The interface is the Claude Tag API on Claude Platform. It changes Claude Tag, which covers Claude's settings on Slack channels and workspaces, and those changes are reported as Activity Feed events. Two conditions shape her plan. The API is available to Claude Enterprise organizations only, so the cruise line must be one. It is also in beta, and its beta header value is `experimental-claude-tag-2026-10-21`.

If she wants to read her changes back as events, the Compliance API must be on for the organization while they are made.